In a slide-deck builder, Claude fills a custom tool with the content of a whole presentation. Users watch an empty canvas while the arguments are buffered, and the developer wants them to stream in finer pieces. A second custom tool, which only sets the color theme, is fine as it is.

The Claude API controls this per tool with `eager_input_streaming`. Setting it to `true` enables fine-grained input streaming for that tool, while `false` keeps standard buffered streaming. The deck-content tool gets this property:

```json
"eager_input_streaming": true
```

The theme tool can carry `"eager_input_streaming": false` to stay buffered. The property is available on user-defined tools only. It can't be applied to Anthropic-provided tools such as the text editor, bash or web search, and on the wait tool it causes a 400 error.